After upgrading a SQL-writing assistant to a different Claude model family, its maintainer copies over the old rule of thumb that more reasoning always buys better queries, and tests only the lowest and highest settings. Both habits are unsafe. On the Claude API the setting in question is effort, and the curve of eval score against effort belongs to each model family separately, so a curve measured on the old family says little about the new one.

These curves are also not always monotonic. Measured cases include a family where medium effort beat high effort, and a score curve with a knee that sampling only the endpoints cannot see. The maintainer should measure on the assistant's own eval, on the family actually being adopted, and should not infer the middle effort levels from the two ends.